Halfway through a long design session, a board game publisher's rules-drafting tool picks up a new configuration, and the stronger model guiding it changes from Claude Opus 4.8 to Claude Opus 5.6. The sidebar that displayed the guidance finds no text to show.

The tool in use is the advisor tool (Messages API, beta header `advisor-tool-2026-03-01`), through which an executor model consults an advisor model. The result type follows the advisor. `claude-opus-4-8` returns `advisor_result` with plaintext in `text`, and `claude-opus-5-6` returns `advisor_redacted_result` with `encrypted_content`. An application that changes the tool's `model` mid-conversation should branch on `content.type`, handle both variants, and send each block back unchanged.

The switch also counts as an edit to `tools`. That matters when the conversation contains thinking blocks, so the developer should review the advisor tool's multi-turn conversation guidance before making the change.